**Changed a plugin's installation setting, but the timestamp stayed the same**

Editing who can use a plugin in Claude Enterprise, sharing it, or receiving a later `content_scan` verdict with no other change does not alter the plugin's modification time in the Plugins API. Serving a different version does alter it, and so does the plugin becoming pinned. Storing a new version normally does too, but a waiting version may register only once it is served; comparing `latest_version_id` with an earlier reading reveals one. The timestamp with this behavior is `updated_at`.